On the Anthropic managed version of Claude Models on Google Cloud, Anthropic manages rate limits and billing runs through Google Cloud Marketplace. On the Google managed version, Google Cloud manages rate limits and also bills for Claude, treating it as Agent Platform usage. The billing paths differ, but charges from either one end up on your Google Cloud bill.